**Q: What rule of thumb decides whether a Claude Managed Agents agent gets `web_search` and `web_fetch`?**

Go by the job description. Set `enabled` to true on either tool only when the job, as described, needs the web. An agent told to look up and summarize online articles qualifies. An agent described as a general helper, or given an open-ended brief, does not, so both tools stay off. If you are building such an agent for someone else, tell them how to switch the tools on.

In the PHP SDK (1.0.0+, classes in `Anthropic\Beta\Agents`), the switch sits in the `configs` array of `BetaManagedAgentsAgentToolset20260401Params::with()`:

```php
$configs = [
    BetaManagedAgentsWebFetchToolConfigParams::with(enabled: true),
    BetaManagedAgentsWebSearchToolConfigParams::with(enabled: true),
];
```

Use `enabled: false` for jobs that don't call for the web.